Rather than refresh dozens of quiet sessions by hand, the administrator of a sports statistics site wants a short Python script that keeps their working files from expiring when a halted agent comes back.

On a self-hosted Claude Managed Agents server, an update with no changes resets a session's idle time. The Python SDK can list the agent's idle sessions and update each one through `client.beta.sessions`:

```python
client = Anthropic()

for session in client.beta.sessions.list(
    agent_id="agent_local_011CYm1BLqPXpQRk5khsSXrs", statuses=["idle"]
):
    print(session.id, client.beta.sessions.update(session.id).updated_at)
```

The loop prints each session's ID and `updated_at` value. An administrator has to run it, from a terminal that points at the self-hosted server. For a paused agent, it runs only after the agent reaches `paused` and just before the unpause. The unpause itself is an HTTP request, because the SDK has no method for pausing an agent.